Claude Fable 5.2 has a base price of $8 per million input tokens and $40 per million output tokens, which is lower than the $10 and $50 charged for Claude Mythos 5.1. The two models match on several specifications: a 1M-token context window, 128K max output on the synchronous Messages API, adaptive thinking that is always on, `high` default effort on the Claude API, and a June 2026 reliable knowledge cutoff.